**I'm new to administering Claude Desktop on macOS. Apart from getting it installed, is there anything about the app that I can set as an admin?**

Yes. Claude Desktop has settings that can be controlled through enterprise configuration. These include auto-updates, extensions and MCP (Model Context Protocol) servers.

Auto-updates are a good one to consider early. Claude Desktop for macOS updates automatically when new versions are released unless enterprise policies disable that behavior. On shared machines, the recommended setup is to turn auto-updates off and manage updates centrally through your mobile device management (MDM) solution. Central deployment of Claude Desktop is available to administrators on Team or Enterprise plans.